Tracking the expiry date of the proxy's server certificate is your job in one of the three certificate options for a Claude Enterprise MCP tunnel installed with Helm. That option deploys no renewal job and no setup component, and it's named "Your own server certificate". The other two both involve the setup component: the install starts by running it when you pick "Setup token", and you hand it your certificate authority (CA) when you pick "Your own CA".